"We're on Google Cloud, so we're covered," an engineer on a language-tutoring app tells her colleague, who wants their Managed Agents requests to appear in the app's traces. The cloud's name does not settle the question, because Google Cloud has two Claude offerings.

For OpenTelemetry tracing in the Anthropic SDK, which emits a span (a trace record) per request, Claude Models on Google Cloud (Anthropic managed) lists both the Messages API and Managed Agents. Claude Models on Google Cloud (Google managed) lists the Messages API alone.

The AWS side splits the same way. Claude Platform on AWS lists both APIs, while Amazon Bedrock and Amazon Bedrock (bedrock-runtime) each list only the Messages API. Every listed entry applies to all models.

The tutoring team therefore confirms which offering it uses. To trace Managed Agents requests on Google Cloud, it picks the Anthropic managed offering. On AWS, the matching choice is Claude Platform on AWS.